**Q: First time with the Zoom Video SDK on Windows, and I only need basic functionality. What's the recommended way to write the delegate class?**

The delegate methods reference in the Zoom plugin for Claude advises copying its `IZoomVideoSDKDelegate` template and implementing all the methods. The template is a class, `MyDelegate`, that derives from the interface and overrides every callback; all 80+ methods must be implemented, though a body may be empty. For basic functionality, it recommends focusing on four groups of events: session, user, video and audio. The class starts like this, with the other overrides following the same pattern:

```cpp
class MyDelegate : public IZoomVideoSDKDelegate {
public:
    void onSessionJoin() override {
        // Called when successfully joined session
    }
    // ...every other callback, even if empty
};
```